# How to run the Step 2 connector calls in the Intake & Assessment subskill

The Prior Authorization Review skill in Anthropic's anthropics/healthcare GitHub repository helps health insurance payers review prior authorization requests. Its first subskill, Intake & Assessment, checks a request through three MCP connectors, each of which supplies tools for healthcare data: NPI for provider verification, ICD-10 for diagnosis codes, and CMS Coverage for coverage policies. The subskill gives Claude this procedure for Step 2.

1. **Announce each call.** Before any MCP or WebFetch call, tell the user which connector is in use and what data is being queried.
2. **Start the three connectors together.** Run the NPI, ICD-10 and CMS Coverage calls concurrently, because parallel MCP calls save time.
3. **Validate the diagnosis codes in one batch.** Pass every ICD-10 code to a single call, and do not repeat the call per code.

   ```python
   icd10_validate(codes=[...])
   ```

4. **Fetch details one code at a time.** The details tool accepts a single code only, so it must not be given an array.

   ```python
   icd10_get_details(code="...")
   ```

5. **Report back.** Once results arrive, display a brief summary of the findings, and show a success notification after each MCP connector invocation. The NPI notification reads `✅👨‍⚕️ NPI MCP Connector invoked successfully`.
6. **Keep any failures.** Store validation failure status, meaning `provider_verified` and code validity, for Step 5. That status is checked against the rules in `rubric.md`, the file that holds the skill's decision logic. Provider verification status must not be ignored when the recommendation is calculated.

The recommendation that eventually results is a draft. The skill requires appropriate professionals to review and confirm it before it becomes a final decision.